**Finding the file behind an agent or skill (TypeScript Agent SDK)**

To locate the file that defines an agent or skill listed in a context usage report, call `getContextUsage()` and read the entry's `path` field, which TypeScript Agent SDK v0.3.304 or later provides for `agents` and `skills.skillFrontmatter`. The value is absolute and refers to the machine running Claude Code. Some entries have no defining file, for example skills built into Claude Code or agents supplied through the `agents` option, and those omit the field.

```typescript
// q is the Query object that query() returned
const usage = await q.getContextUsage();
console.log(usage.agents.map((a) => a.path));
```